**Did each engineer at Satispay have to install and set up Claude Code on their own machine?**

No, engineers had nothing to configure. Satispay shipped Claude Code to every engineering laptop through its managed device fleet, so the tool was available on an engineer's first day. IT support handled the rollout, which took 30 days from the decision to full coverage, according to Anthropic's case study of the Italian payment network. The decision itself followed a separate 30-day evaluation in mid-2025, in which Satispay compared Claude Code with another AI coding tool on real tickets.